A warehouse-robotics team needs a rollout plan for moving Claude from one field-support Slack channel to another, using the same Terraform block. Technicians want to know whether there will be a gap.

Replacing a channel in Claude Tag (beta, Claude Enterprise organizations only) takes three applies of the `anthropic_beta_claude_tag_slack_channel` resource:

1. Set `deletion_protection = false`. Add `enabled = false` if Claude is on in the old channel.
2. Put the new channel's IDs in `slack`, the argument for Slack's own workspace and channel IDs.
3. Set `deletion_protection = true` and the `enabled` value that the new channel needs.

The first step stands alone because the provider reads protection from state, so one apply can't both disable it and remove a channel. As for the gap: if the first apply sets `enabled = false`, Claude is off in the new channel between the second and third applies. The second apply removes the old channel irreversibly.